The Claude Code Analytics API is among the capabilities that Claude Platform on AWS, the Anthropic-operated offering reached through an AWS account, doesn't currently provide. The same goes for the Claude Code workspace with its automatic rate limits. Usage from Claude Code is still visible on this platform, but it shows up in the general usage view and has no dedicated screen.